An upload, an export or a paste from the advisor is how holdings are obtained when the connected portfolio system runs reports but does not return structured holdings. The details in question are each holding's quantity, market value and cost basis. The advisor is the origin of this data because a system of that kind has none to supply through its tools, a point made in `partials/rules/report-only-systems.md` within Anthropic's Claude for Financial Advisors plugin.